A textile mill standardized on Azure wants its quality agent to look at photos of fabric defects, and the administrator asks what to grant and where the setting goes. On self-hosted Claude Managed Agents running on Kubernetes, Azure Blob Storage can act as the file store that turns on the Files API (in preview). The server's workload identity needs the Storage Blob Data Contributor role. The setting belongs under `server.config.files.store` in the server values file, with `backend: azure` plus an account and a container:

```yaml
server:
  config:
    files:
      store:
        backend: azure
        azure: {account: acmecmafiles, container: files}
```

The mill replaces `acmecmafiles` and `files` with its own account and container names, applies the change, and looks for the store test result in the server log.